**Reading a rejected async tools request**

A developer building a warehouse inventory assistant lets Claude start slow stock counts and receive the totals later. One request fails, and she wonders whether Claude produced something bad.

Claude never saw that request. Validation errors for Messages API requests that use async tools on Claude Platform are generally 400 `invalid_request_error` responses, and the API returns them before it calls Claude. The request itself needs the correction.

Most of these messages open with the path of the block or field at fault:

```text
messages.2.content.0: a `tool_result` can set `status: "running"`, or follow an earlier result of the same call, only when the call's tool is a custom tool that the request defines.
```

The path counts from zero, so `messages.2.content.0` is the first block of the third message. She opens that block in the conversation she sent and checks it against the rest of the error text.